A junior programmer has joined a small studio that makes a Mac app for virtual fitness classes. She opens a folder of Zoom video reference files and does not know which to read first.

The `zoom-video-sdk-macos` skill, in the partner-built Zoom plugin of Anthropic's `knowledge-work-plugins` repository, settles this with a numbered "Start Here" list for the Zoom Video SDK on macOS:

```text
1. macos.md
2. concepts/lifecycle-workflow.md
3. concepts/architecture.md
4. examples/session-join-pattern.md
5. scenarios/high-level-scenarios.md
6. references/macos-reference-map.md
7. references/environment-variables.md
8. references/versioning-and-compatibility.md
9. troubleshooting/common-issues.md
```

She begins with `macos.md`, then reads the two concept files on lifecycle workflow and architecture. The session join example and the high-level scenarios follow. Three reference files come next, covering the macOS reference map, environment variables, and versioning and compatibility. The troubleshooting file on common issues is last.